A research lab's Claude project stopped reflecting the team's shared material. Ingrid, who administers the organization, suspects someone unhooked or reconfigured a connection that feeds the project's knowledge base.

Those connections are called sync sources, and the Compliance API activity feed (`GET /v1/compliance/activities`) tracks them with three activity types:

- `claude_project_sync_source_created`: a source was connected to a project's knowledge base.
- `claude_project_sync_source_deleted`: a source was disconnected.
- `claude_project_sync_source_updated`: a source's configuration was updated.

All three carry `claude_project_id` (the tagged ID of the project), `claude_project_sync_source_id` (the tagged ID of the per-project sync source) and `provider`, along with an `actor`.

Ingrid passes the three names in the `activity_types[]` query parameter, which cannot be combined with `exclude_activity_types[]`. She keeps the activities with her project's ID and groups them by sync source ID to see each source's history.